RFC 3339 is the format of both timestamps that the Anthropic Terraform provider reports for a listed webhook endpoint, and each one is delivered as a string. The time of the most recent change is in `updated_at`, while the time of creation is in `created_at`. These two read-only attributes belong to every entry in `items` of the `anthropic_beta_organization_webhooks` data source.